A market-research firm runs its focus groups in English on Zoom, and its data engineer wants the live text feed held to English rather than switching languages by itself.

The transcript media handshake in Zoom RTMS, the WebSocket protocol for live meeting media, supports explicit Language Identification (LID) control. The Zoom Plugin's RTMS connection reference, in Anthropic's knowledge-work-plugins repository, shows a msg_type 3 media handshake with `media_type: 8` for transcripts and settings under `media_params.transcript`:

```javascript
mediaWs.send(JSON.stringify({
  msg_type: 3,
  protocol_version: 1,
  meeting_uuid: idValue,
  rtms_stream_id: streamId,
  signature,
  media_type: 8, // TRANSCRIPT
  media_params: {
    transcript: {
      content_type: 5,   // TEXT
      src_language: 9,   // English
      enable_lid: false  // Lock to src_language instead of auto-switching
    }
  }
}));
```

`content_type: 5` requests text and `src_language: 9` selects English. Setting `enable_lid: false` locks the transcript to `src_language`, which gives the engineer the fixed language he wants.